**I've built rule engines before, so I expected sender and subject filters in the listener config. Where do they go in the email-agent demo?**

They go in the handler. In the email-agent demo (anthropics/claude-agent-sdk-demos), each TypeScript listener exports a `config` and an async `handler`. The config names the event to listen for, such as `email_received`, but has no filter fields. The example listeners test the email in code and return early when it doesn't match:

```typescript
export async function handler(email: Email, context: ListenerContext): Promise<void> {
  if (!email.from.includes("boss@company.com")) return;

  const subject = email.subject.toLowerCase();
  if (!subject.includes("urgent") && !subject.includes("asap")) return;

  await context.notify(`Urgent email: ${email.subject}`, { priority: "high" });
}
```

Typical checks look at `email.from` or at a lowercased `email.subject`. Anything placed after those guard lines runs only for matching mail.